**`models.settings` and the built-in catalog**

`models.settings` is a map keyed by model ID that layers changes over the model catalog built into a self-hosted Claude Managed Agents server. It has no default value and no environment variable, so it is written in the YAML settings file. An entry either alters a model that the catalog already holds or adds one to it. For a model already in the catalog, each field that the entry omits keeps its built-in value.